An on-call site reliability engineer finds that her Terraform configuration for an AI agent still lists an opt-in header value that Anthropic's API no longer accepts. She needs the right way to get the configuration applied again.

The value sits in `betas`, an argument of the `anthropic_beta_agent` resource in the Anthropic Terraform provider (public beta). That list of strings holds values sent in the `anthropic-beta` header for a Claude Managed Agents agent, on top of the always-sent `managed-agents-2026-04-01` and the provider's own `betas`.

For the case where the API stops accepting one of those values, the provider's documentation prescribes two steps. She corrects the list in the configuration, and then she applies with the `-refresh=false` flag:

```
terraform apply -refresh=false
```

A change to the `betas` list alone updates the resource in place.